A record that has `schema_version` but lacks `type` and `organization_id` matches the file format, not the responses of Anthropic's beta Safety Cases API (Compliance API). That pattern holds for the file versions of both cases and notices, the latter being Safety Notice files. If the record also contains `transcripts[].object_key` and `derived_data_object_keys`, it's a Safety Case file. Anthropic can write these to a bucket in the customer's own cloud account as another way to read and respond to cases.